Ines administers Claude for an architecture firm whose staff use Claude Desktop. She wants the model picker to stop offering the long-context choice, so that each model appears without a 1M context option.

Her firm serves Claude Desktop from the Claude apps gateway, so the fix belongs in `gateway.yaml`. She sets `CLAUDE_CODE_DISABLE_1M_CONTEXT: "1"` in the `env` block under the policy's `cli` key:

```yaml
managed:
  policies:
    - match: {}
      cli:
        env:
          CLAUDE_CODE_DISABLE_1M_CONTEXT: "1"
```

A colleague had earlier listed `corp-sonnet[1m]` by hand in the `models` section. The gateway still serves any entry whose `id` ends in `[1m]`, even with the variable set, so Ines deletes that entry too.

The setting isn't limited to Desktop. The variable also reaches the terminal Claude Code sessions of every developer the policy matches.